Ahmed has written MCP servers before. Now he wants one that tells Claude Code when a nightly import job fails, and he needs to know what such a server has to do beyond the usual.

The server he has in mind is a Claude Code channel, an MCP server that pushes events into a session. It has three duties:

1. Declare the `claude/channel` capability, which makes Claude Code register a notification listener.
2. Emit `notifications/claude/channel` events whenever something happens, such as the failed import.
3. Connect over the stdio transport.

Ahmed can use the list as a checklist when reviewing his code: the capability in the server's configuration, the notification call in his job-failure handler, and a stdio connection. Channels are in research preview, and Team and Enterprise organizations must explicitly enable them.